A one-line task and a string of grading criteria are the two pieces of text behind a graded run in Claude Managed Agents. The task, such as "Write a competitor-pricing report as report.md", goes in `description`. The criteria are wrapped in a small dict and passed as `rubric`. Together they form a `user.define_outcome` event, which Python code delivers through `client.beta.sessions.events.send` in place of a `user.message` kickoff:

```python
criteria = "- Output is a single `report.md` in /mnt/session/outputs/"
outcome = {
    "type": "user.define_outcome",
    "description": "Write a competitor-pricing report as report.md",
    "rubric": {"type": "text", "content": criteria},
}
client.beta.sessions.events.send(session_id=session.id, events=[outcome])
```